**Troubleshooting: a spend limit increase request is missing from the Claude API list**

*Symptom:* A call to `GET /v1/organizations/spend_limit_increase_requests`, the Claude API's List Spend Limit Increase Requests endpoint, succeeds, but an expected request is absent from the results.

*Check 1: The request may be on a later page.* Results come newest first, and `limit` defaults to 20, so an older request can fall beyond the first response. Raise `limit`, which accepts a minimum of 1 and a maximum of 1000, or follow the cursor: take the `next_page` string from the response and send it as the `page` query parameter. Treat that value as opaque and do not build one yourself.

*Check 2: A status filter may be hiding it.* The optional `status[]` parameter is an array of `SpendLimitIncreaseRequestStatus` values, and the allowed values are `"approved"`, `"denied"` and `"pending"`. A call filtered to `"pending"` does not show a request whose status is `"approved"` or `"denied"`. Leave `status[]` out to get requests of every status.

*Check 3: The requester filter may hold the wrong value.* The optional `actor_ids[]` parameter is an array of strings that narrows results by requester, meaning the person who made the request. Its values are `user_...` tagged IDs, such as `user_01WxYzAbCdEfGhJkMnPqRsTu`. Confirm that the ID belongs to the right person, or drop the filter.

*Check 4: The requester may have left.* The endpoint leaves out any request whose requester is no longer a member. If the person's membership has ended, the absence is expected, and changing filters or page size does not bring the request back into the list.